Tidying up a food-truck menu translator on Amazon EKS, an engineer finds two token files in one pod and considers deleting one as a duplicate. They do different jobs.

The first is the IRSA (IAM roles for service accounts) token. The EKS pod identity webhook sees the `eks.amazonaws.com/role-arn` annotation on the service account, projects this token automatically, and exposes its path as `AWS_WEB_IDENTITY_TOKEN_FILE`. Its audience is `aud: sts.amazonaws.com`, and it exists for assuming the AWS role and making AWS API calls.

The second serves Workload Identity Federation (WIF), the exchange of an identity token for Claude API access. It is projected separately with `audience: https://api.anthropic.com` and mounted at a dedicated path, such as `/var/run/secrets/anthropic.com/token`. The IRSA token must not be reused for the Anthropic exchange, so the second file stays.